Claude Science (beta) in Claude can connect to a lab's server or cluster, provided the machine runs Linux, including Windows Subsystem for Linux (WSL), or is an Apple silicon Mac. Connections from the standalone Claude Science app don't carry over, so each machine has to be connected again. There are two methods: remote control, which is recommended, and SSH, which remains an option if you used it in the app. On Team and Enterprise, these options aren't available to every organization yet, and HIPAA organizations can't use remote control.